**Checking for Specialized, Red Team or Defense Access**

Whether an end customer holds Defense Access in the Cyber Verification Program cannot be inferred from Red Team Access or Specialized Access, because none of the tiers implies another. A platform checks the specific one: Defense Access is key `c`, Red Team Access is key `b`, and Specialized Access is key `a`. A key outside these three can be skipped, since Anthropic may introduce further tiers. The keys live in `programs.cyber.tiers` on the customer's Claude API user profile (beta), when the request carries no user-profiles beta header.